Anthropic's Product Design team ran Claude Code in autonomous loops, according to Anthropic's July 24, 2025 article. Members fed the agentic coding tool Figma design files, and it wrote the code for the new feature, ran tests and iterated continuously. The team reviewed the solutions before final refinements. In one case, Claude built Vim key bindings for itself with minimal human review.